**Reporting an exception from a background tool to Claude**

*My Python worker thread threw halfway through a long job. Claude only has the earlier result that said the tool was still running. How do I tell it the call broke?*

Give the call a final result marked as failed. Anthropic's async tool loop tutorial, which calls the Messages API directly, builds a `tool_result` with the original `tool_use_id` and `"status": "failed"`. Its content holds three things: the package name that the call was testing, the error type, and the error message. Here `future` is the finished future for the call, and `results` is the list being collected:

```python
error = future.exception()
if error is not None:
    results.append(
        {
            "type": "tool_result",
            "tool_use_id": tool_use_id,
            "content": f"{package}: {type(error).__name__}: {error}",
            "status": "failed",
        }
    )
```